"The task explains itself, so why write criteria?" reasons a developer at a moving company who wants an agent to turn walkthrough notes into an inventory CSV. He seeds the session with only a description, and the create call returns a 400.

He is using an outcome in Claude Managed Agents (beta), where a grader scores the agent's work. Every `user.define_outcome` event must include a `rubric`. One placed in `initial_events` (the events supplied at session creation) without a rubric rejects the whole create. The rubric is Markdown with explicit criteria that can each be graded alone.

```python
RUBRIC_MD = """
- The CSV has a `room` column
- The CSV has a numeric `quantity` column
- Every item in the notes appears once
"""

outcome = {
    "type": "user.define_outcome",
    "description": "Build an inventory CSV from the walkthrough notes",
    "rubric": {"type": "text", "content": RUBRIC_MD},
}
```

Adding this Python dictionary to `initial_events` supplies the missing field.